**Q: My Vouch pipeline died halfway through. If I use vouch-resume, the phases that already finished stay as they are, correct?**

Correct. In the Vouch plugin from the Claude marketplace, vouch-resume picks up a failed or interrupted vouch run by re-running only the phases that are in the failed or skipped state, and it does so without disturbing completed phases. A crash like yours is one of the situations it is meant for. It is also useful after topping up the budget, which vouch-run debits per stage as a pipeline executes.